**Q: There's a `container` field on one of my Claude API responses. What am I supposed to do with it in a hand-written loop?**

**A:** Store its `id` and send it back. A `container` can appear when code execution runs, and that includes the dynamic filtering done by the web tools. From that point on, pass the last `container.id` you received as `container` on every later request. In Python:

```python
response = client.messages.create(
    model="claude-opus-5-6", max_tokens=16000, messages=messages,
    tools=tools, container=container_id,
)
```

Here `container_id` holds the most recent ID. Update it when a response brings a `container`; when a later response has none, keep the ID you already have. Requests that use Skills send `container={"id": <id>, "skills": [...]}` instead of the bare ID.